The typical 5-day close calendar in the close-management skill of Anthropic's finance plugin assigns activities and owners to each business day after month-end. On T+1, the first such day, staff accountants and payroll handle cash entries, payroll, accounts payable (AP) accruals, depreciation, prepaid amortization and intercompany posting. On T+2, the revenue accountant, the AP/AR staff and treasury are responsible for revenue recognition, the remaining accruals, subledger reconciliations for accounts receivable (AR), AP and fixed assets (FA), and foreign exchange (FX) revaluation.